# A tour of five controls on the Inference hooks settings page

An Owner or Primary owner of a Claude Enterprise organization reaches this page through **Data and privacy** in claude.ai. The controls decide what goes to the AI security server, the endpoint that returns allow or deny verdicts.

**Mode.** Found under **Failure handling**, it offers **Allow the request**, **Block the request** and **Shadow mode**. Picking either of the first two ends shadow mode, and verdicts are enforced again once enforcement is on.

**Enforce verdicts.** Selecting **Shadow mode** is not enough to start traffic. Prompts begin flowing to the server only after this switch is turned on. With both set, the page displays the **Shadow mode — not blocking** badge, which tells you that the server is returning verdicts and that its denies stop no requests.

**Check files.** This beta switch, off by default, sends a file frame for each covered upload.

**Send file content.** Also off by default, it adds the whole file to file frames where the upload route can send it. A Microsoft Purview sensitivity label rule works without it, because Anthropic reads labels from the bytes of Word, Excel, PowerPoint and PDF files in either position. Left off, a file frame has no bytes or text from the file.

**Check prompts and tool calls.** This one starts on. While it is on, text extracted from an allowed file can still arrive inside a prompt frame. Deciding by label without receiving that text takes this switch off as well as **Send file content**. The server then stops receiving members' prompts, tool calls and text that an app puts in a message, and it checks none of them.

Organizations on a HIPAA-ready Enterprise plan, and a few other organization types, don't see the file settings and can't turn off **Check prompts and tool calls**.